**Q: Which calls list, inspect and remove projects in Anthropic's Compliance API, and in what order does the list come back?**

A: Three endpoints handle those jobs:

```
GET    /v1/compliance/apps/projects
GET    /v1/compliance/apps/projects/{project_id}
DELETE /v1/compliance/apps/projects/{project_id}
```

Listing returns project metadata and supports filtering. Its results are sorted chronologically by `created_at`, in ascending time, which puts the earliest-created projects first. Adding a `project_id` to the path with `GET` returns detailed information for that specific project. Sending `DELETE` to the same path deletes the project for compliance purposes, so the HTTP method is what separates reading a project from removing it.